A developer who wants vulnerabilities found and fixed ahead of a production release can use the automated security review features included in Claude Code. One caution applies: a team should keep its manual code reviews and its other security practices in place. The automated check identifies many common issues, such as SQL injection risks and cross-site scripting, and it works as an addition to those existing safeguards, not as a substitute for them.